**If I set `ExpiresInSeconds` on a Claude file upload in Go, I can count on the data being deleted at that moment, correct?**

Don't assume that. File expiry in the Claude Files API is not a guaranteed-deletion control. `ExpiresInSeconds`, the field on `anthropic.FileUploadParams` in the Anthropic Go SDK, sets when a file expires, and a message request that references the file after expiry fails. That behavior is not a promise that the file's data has been deleted.

Before you rely on expiry for any data-handling purpose, read up on how file expiration works in the Files API. This applies to uploads made through `client.Files`, which is out of beta and used with no beta header on Go SDK 1.65.0 or later.